Administrators looking for per-user usage and cost reports, Claude Enterprise analytics, spend limits, role-based access control (RBAC) groups and roles, or Plugins and Plugin Marketplaces find them in the Admin API, where the Anthropic CLI (`ant`) added them on 2026-09-30 in release 1.37.0. Removing a plugin's org-wide installation setting became possible then too. That release marked the Organization API endpoints as generally available, after `ant` had begun supporting them on 2026-08-26 in release 1.27.0.